A UI-testing service sends screenshots of dense dashboards to Claude and asks it to spot broken widgets. Small labels got lost, so the developer wrote code that slices each screenshot into four tiles and sends them separately.

High-resolution image input on Claude Opus 4.7 may make the slicing unnecessary. Introduced on April 16, 2026, it raised the maximum image resolution from 1,568 to 2,576 pixels on the long edge, for better performance on screenshot understanding, computer use and document analysis. A screenshot up to 2,576 pixels on its long edge fits whole.

Nothing has to be switched on: support is automatic on Claude Opus 4.7 and needs no beta header. The tradeoff is token use, because images might consume up to approximately 3x more image tokens than on prior models. The developer should recheck cost estimates per screenshot.